At Olumide's company, access levels in the Claude organization are managed by the identity provider. He names a product lead to run Claude's setup in #roadmap, but the lead's level doesn't change, and the Members page won't let him change it.

This is expected for Claude Tag channel managers, the Enterprise plan role for setting up Claude in specific Slack channels. The role works only for members on the **Custom roles** access level. When an identity provider manages access levels, a level can't be changed on the Members page, and adding a channel manager doesn't move them to **Custom roles**.

The fix is made through the identity provider. Olumide puts the channel managers in an identity provider group and maps that group to the **Custom roles** level.